Your Anthropic account team is the contact when colleagues who work in claude.ai need Claude to use a Model Context Protocol (MCP) server inside the organization's private network, such as one for an internal knowledge base. What you ask the team for is access to MCP tunnels in Claude Enterprise. If the server were already reachable from the internet, a custom connector in claude.ai would be the route, with no tunnel involved.